Usage incurred before a Claude Platform private offer is accepted cannot be discounted retroactively, Anthropic warned on May 11, 2026. To make sure discounts are applied correctly, Anthropic asks anyone with an existing Bedrock private offer to speak first with an account executive at Anthropic or AWS. That conversation should happen before the customer begins using the Claude Platform on AWS.